If room in the context window is the tighter constraint, a Claude API request can limit thinking to the last N assistant turns with `{type: "thinking_turns", value: N}`, where N is above 0. If cache performance comes first, the request can hold on to every thinking block with `"all"`, the setting that maximizes prompt cache hits. Either value goes in the `keep` option of `clear_thinking_20251015`, the thinking block clearing strategy of context editing, a beta that uses the `context-management-2025-06-27` header.